**Prefix check: the cost of a change**

The prefix check on Claude models with preserved thinking, such as Claude Opus 5.6, works along similar lines to prompt caching but carries a heavier consequence. With caching, altered content merely misses the cache. With the prefix check, an alteration to `system`, `tools`, or an earlier message makes the thinking that already follows it invalid. The damage is bounded: thinking blocks positioned before the change stay valid, and so does the thinking Claude generates after the change was made.